**Can I parse a Claude project ID, say to pull out a prefix or check it with a regex, before calling the tags endpoint?**

Avoid it. Code that calls the Admin API's project tag endpoints (in beta) should treat a project ID as an opaque string, that is, a value whose contents you don't interpret. Keep it exactly as you received it and send it unchanged as `{claude_project_id}`:

```
GET https://api.anthropic.com/v1/organizations/apps/projects/{claude_project_id}/tags
```

The same goes for the `POST` to that path, which updates a project's tags. Don't split the ID, reformat it or rebuild it from pieces.